**Handling image-only drawings at RFQ intake**

Some RFQ drawings arrive as images whose dimensions are not available as text. Anthropic's claude-for-manufacturing plugin handles these by pulling out only what can be seen and sending that line item to a person for review. Inferring a tolerance is off limits. Every entry in a line's `specs` list must cite its origin in `source_ref` and state how it was read in `reading_basis`, and an entry missing either one is disallowed. These requirements are set by the plugin's intake form contract.